AppArmor can stop the sandbox on Linux hosts, for example Ubuntu 24.04 reached over SSH. In third-party (3P) deployments, Claude Desktop v4.16336.0 (2026-11-03) changed how Code sessions handle that case: shell commands that used to fail now run unsandboxed. As a result, `coworkEgressAllowedHosts` and `allowedWorkspaceFolders` don't limit them. An AppArmor profile for bubblewrap on the host restores the sandbox.